**Get and update: the two Bundle plugins operations in Python**

Listed in the API reference under `beta/organization/claude_tag/bundles/plugins`, the Bundle plugins endpoints read and change the plugins of a Claude Tag Bundle, which gives Claude tools in attached Slack channels and workspaces. They belong to the beta Claude Tag API, for Claude Enterprise organizations only. In the Python SDK, `retrieve` gets the list and `update` replaces all of it, removing any plugin left out:

```python
import anthropic

client = anthropic.Anthropic()
bundle_id = "capp_011CZkZjLP1cWxj5EtMmdgbq"

current = client.beta.organization.claude_tag.bundles.plugins.retrieve(bundle_id)

client.beta.organization.claude_tag.bundles.plugins.update(
    bundle_id,
    plugin_ids=[*current.plugin_ids, "plugin_01Mr2wP7sU3aJ8vX5cY6nS9t"],
)
```